Omar has just become head of engineering at a real-estate analytics firm. He has to add new hires to the company's Claude Console organization, change what existing staff can do, and still step in on keys or payments when someone is on holiday.

Only one of the Console's six roles lists all of that: Admin. An Admin can perform every action available to the User, Developer, and Billing roles, so Omar could use the playground, manage API keys, view session traces, and manage billing details. On top of those, the Admin role can manage users and their role assignments. A Developer role would cover his technical tasks and a Billing role the financial ones, but neither lists user management, which is why Omar needs Admin.